The onboarding robot at a coworking-space company invites ordinary members without trouble, yet it fails whenever a new hire is supposed to arrive with top-level rights. The job runs unattended, with an access token from a federation rule that carries the `org:admin` scope.

That scope suits sensitive actions in the Admin API, but managing admins is narrower. A token from a federation rule cannot invite an admin, give a member the admin role, or change or remove an admin in a Claude Console organization, even with `org:admin`.

An existing admin can handle those cases with an access token from signing in with the `ant` CLI, used from an allowlisted address if IP allowlisting is on. If the automated job itself has to manage admins, an admin can turn on the exception for API keys, accepting that someone who finds a leaked key could then perform sensitive actions too.